Gas and network fees need an EXPENSE account, realized gains an INCOME or OTHER_INCOME account, and losses an EXPENSE or OTHER_EXPENSE account before ERP rules can be designed on Tres Finance. Staking rewards, revenue, operations and payments call for income and expense accounts chosen from the tags an organization actually has. Holdings need inventory accounts, split by asset in `by_asset` mode or by wallet in `by_wallet` mode. An ASSET-type clearing account is required only where clearing tags like SWAP or BRIDGE appear. The TRES Finance plugin's `tres-erp-rule-suggestions` skill lists these as required account types.